Before asking his administrator to hook up a new collection of Plugins, a developer named Tunde wants proof that it will load properly in claude.ai. He does not want a trial run to leave anything behind.

Two beta Organization endpoints in the Claude API run this check. Each one reports whether a plugin marketplace would synchronize into claude.ai, and neither connects the marketplace nor stores it. Which one to call depends on where the files are:

```
POST /v1/organizations/plugin_marketplaces/validate_repository
POST /v1/organizations/plugin_marketplaces/validate_archive
```

If the marketplace lives in a public GitHub repository, `validate_repository` is the right call. Tunde's copy is still a folder on his laptop, so he uses `validate_archive`, which takes the marketplace directory uploaded as a `.zip`.